**Node.js, Zoom PKCE. How do I generate the two values?**

For PKCE (Proof Key for Code Exchange) you need a random verifier and a challenge derived from it. The zoom-oauth skill in the partner-built Zoom plugin (anthropics/knowledge-work-plugins) produces both with the `crypto` module:

```javascript
const crypto = require('crypto');

function generatePKCE() {
  const verifier = crypto.randomBytes(32).toString('base64url');
  const challenge = crypto.createHash('sha256').update(verifier).digest('base64url');
  return { verifier, challenge };
}
```

The verifier is 32 random bytes encoded as `base64url`. The challenge is the SHA-256 hash of that verifier string, also encoded as `base64url`. The challenge is sent with the authorization request, and the verifier is sent later in the token exchange.